To surface new long and short investment ideas, the Market Researcher plugin in the Claude marketplace includes a component that brings quantitative screens, thematic research and pattern recognition together. The plugin's listing describes this work as "Systematic stock screening and investment idea sourcing." The component responsible for it is named idea-generation.